**One request for a narrative, matrix, flowchart and gap check**

To get a full set of SOX controls documents with problem steps called out, a Claude Cowork user needs a single message. It should cover the narrative's format, what the matrix maps for every risk, the flowchart and the two kinds of issue to flag. With Claude given access to the folder of walkthrough notes, the wording is:

```
Here's how this process runs. Write the process narrative in our standard format, build the risk and control matrix mapping each risk to its control, owner, and frequency, and draw the flowchart. Flag any step where a control looks missing or a segregation of duties issue shows up.
```